`enabled = false` under `[sandbox.network]` in config.toml blocked network access from the local code-execution sandbox of the Claude Science desktop app, the environment where it ran analysis code on the member's computer.

```toml
[sandbox.network]
enabled = false
```

A similarly named key, `network_isolated` under `[sandbox]`, didn't control this behavior. The desktop app has closed, and Claude Science is now part of Claude.